"Does this upgrade notice concern us or not?" a product manager at a hotel chain asks about its housekeeping-roster agents on Google Kubernetes Engine (GKE). The developer needs a yes or a no.

The agents use self-hosted Claude Managed Agents, whose sandboxes depend on the Agent Sandbox add-on. GKE's automatic upgrades replace that add-on's `v1alpha1` API with `v1beta1`. Two checks settle the question, and `v1alpha1` in either one means migrate.

First, the cluster's stored versions:

```bash
kubectl get crd sandboxes.agents.x-k8s.io -o jsonpath='{.status.storedVersions}'
```

Repeat it for `sandboxclaims`, `sandboxtemplates` and `sandboxwarmpools`, each followed by `.extensions.agents.x-k8s.io`.

Second, each environment's install of the sandbox chart:

```bash
helm get manifest cma --namespace cma
```

Substitute every environment's own Helm release and namespace, and read the API version of the `SandboxTemplate` object. The GKE version then determines which migration path applies.